**`/permissions` as a check on server-managed rules**

The `/permissions` command in Claude Code shows a user's effective permission rules. Organizations on Claude for Teams or Claude for Enterprise can use it to verify that managed permission rules are active, meaning the rules that an Owner defined in server-managed settings on claude.ai. The user restarts Claude Code first and then runs the command:

```
/permissions
```

Restarting matters because clients pick up updated server-managed settings at their next startup or hourly polling cycle.